**I pulled a physician's record with Claude's NPI Registry connector and it lists a license number and state. That means she's licensed, right?**

No. A National Provider Identifier (NPI) record is not proof of a license. The Centers for Medicare & Medicaid Services (CMS) warns that issuing an NPI does not ensure or validate that a provider is licensed or credentialed. The license numbers and states that Claude shows you through the NPI Registry connector are what the provider reported, so they tell you what she listed and not whether the license is active. To confirm that it is active, check with the state licensing board.